**Do all clients treat a leftover `ANTHROPIC_API_KEY` the same way?**

*Our stack mixes the `ant` CLI, SDK services and a few other clients. Some hosts may have the key set next to a customer's OAuth token.*

They fall into three groups for Linked billing (Claude Platform OAuth beta), where a customer's access token can bill only that customer:

- The `ant` CLI, and any SDK client that reads the token from `ANTHROPIC_AUTH_TOKEN`, sends the key in place of the token.
- An SDK client that receives the token when you build it sends only the token.
- Other clients can send both credentials.

When the key goes out, the Claude API authenticates the request with it, so the request isn't limited to that customer. Unset `ANTHROPIC_API_KEY` wherever a customer's token is used.